Before a discovery call with a software engineer who manages his own accounts, an advisor named Marcus wants to be sure he leaves with everything a pitch will need.

Step 1 of the investment-proposal skill, in the meeting-prep-agent plugin of anthropics/financial-services, tells Claude to gather eight items:

- The prospect's name and household details.
- The current situation: an existing advisor or self-directed, and what prompted the meeting.
- Assets: estimated AUM (assets under management), account types, and current holdings if shared.
- Goals, such as retirement, wealth preservation, growth, income, education or estate.
- Risk tolerance: conservative, moderate, aggressive, or a questionnaire score.
- Constraints: ESG (environmental, social and governance) preferences, concentrated stock, illiquidity needs.
- Fee sensitivity: what they pay now.
- Competition: who else they are considering.

Marcus can use the list as his call agenda and then pass the answers to Claude.